To begin pulling on-chain data into Tres Finance for wallets that are already onboarded, Claude sends one GraphQL request through the TRES MCP `execute` tool. The request carries a Boolean for the collection mode and a list of IDs for the wallets, and it selects `status`, `message` and `commitId` in the response:

```graphql
mutation TriggerCommit(
  $balancesOnly: Boolean
  $internalAccountIds: [ID]
) {
  triggerCommit(
    balancesOnly: $balancesOnly
    internalAccountIds: $internalAccountIds
  ) {
    status
    message
    commitId
  }
}
```

That mutation is `triggerCommit`, and the instructions to run it come from `tres-data-collection-commit`, a skill in the TRES Finance plugin for Claude Code.